**I've read plenty of automated contract reviews that mark everything as top severity and end with "escalate to legal." The commercial-legal plugin's vendor review is supposed to check for that before it delivers, isn't it?**

Yes. The pre-delivery quality checklist in the `vendor-agreement-review` skill of Anthropic's commercial-legal plugin covers both complaints and adds a third point. Risk levels must be calibrated, which the checklist explains as "not everything is Critical". The approver must be named, and the phrase "escalate to legal" does not satisfy the check. Every issue must also come with specific replacement language, meaning actual proposed wording for the contract term in question.